`tool_type` and `toolset_name` are fields of `tool_info`, the object describing each tool in an Inference hooks tool call frame (Claude Enterprise only). `tool_type` appears on every platform tool, meaning one the Claude API runs, and on some client tools. It is the versioned type of an Anthropic-defined tool, such as `web_search_20250305`; match it exactly without parsing out a name or date. `toolset_name` appears on some tools and names the server or group of tools the tool belongs to. It isn't a stable identifier.